Some APIs answer a file request by redirecting to storage. For a Claude connector that returns downloads through the experimental MCP files extension, the redirecting address is the wrong one to hand over. Your server should make the request itself, stop at the redirect, and read the `Location` header. Going further can spend a single-use link. The storage address found there must be on an approved host, and it may be created only after confirming the user's permission to read the file. That address becomes the download target's `url`.